**Q: First time doing this. My manager asked me to attach a note about how I used Claude on a project. Is there a checklist of what goes in it?**

Yes. The note is an AI diligence statement, and it should include five elements:

1. What AI assisted with, named as specific tasks.
2. Which AI tool you used, such as Claude.
3. What you reviewed and your general involvement, including how you verified the output.
4. What you changed, meaning where you revised, added to, or overrode AI-generated content.
5. Who is responsible, stated as an affirmation that you stand behind the final output.

Together these tell your manager what the AI did, what you did, and how the result was checked.